A podcast network has its tooling on Amazon Bedrock (bedrock-runtime) and wants an agent that searches old transcripts, considers each hit, and decides what to search next. The engineer is choosing a model that supports interleaved thinking, Claude's reasoning between tool calls.

Through the Messages API on bedrock-runtime, the feature is available for:

- Claude Fable 5.2, 5.1 and 5
- Claude Mythos 5.2 and 5.1
- Claude Opus 5.6, 5.5, 5, 4.8, 4.7 and 4.6
- Claude Sonnet 5.6, 5.5, 5 and 4.6
- Claude Haiku 5.5

Claude Mythos 5 is not listed for this platform. Two more models, Claude Opus 4.5 and Claude Haiku 4.5, have interleaved thinking in beta. Picking either one means using extended thinking, which is deprecated, together with the `interleaved-thinking-2025-05-14` header.